Delivering quality context is what Netflix's internal AI infrastructure strategy is said to accomplish, and three elements are credited with it. The first is centralized infrastructure, the second is configuration management, and the third is a set of rigorous evaluation frameworks. This account of the strategy comes from the description on claude.com of an on-demand webinar by Netflix and Anthropic, "Scaling AI Agent Development at Netflix: Production Insights with Claude Sonnet 4.5".